**Changing who belongs to a group with the Claude API**

Seeing who is in an RBAC (role-based access control) Group, putting a User into it and taking a User out are three separate requests in the Claude API's beta organization endpoints:

```http
GET /v1/organizations/rbac_groups/{rbac_group_id}/members
POST /v1/organizations/rbac_groups/{rbac_group_id}/members
DELETE /v1/organizations/rbac_groups/{rbac_group_id}/members/{user_id}
```

The API cannot add or remove members when the group's source type is `"scim"`, which marks a group provisioned by an identity provider. In order, the endpoints are named List RBAC Group Members, Add RBAC Group Member and Remove RBAC Group Member.